Credit card, pay later, invest, crypto and rewards are the five areas that have a summary tool when Claude is linked to a user's OnePay accounts. The exact names are:

```
get_credit_card_summary
get_pay_later_summary
get_invest_summary
get_crypto_summary
get_rewards_summary
```

These account for five of the 20 tools shown on the Claude marketplace page for the OnePay integration.